Halfway through booking a meeting room, Ravi's service sometimes finds two rooms free and needs the person to pick one. His workaround is to fail the call with a message, hoping Claude asks the user and then tries again.

MCP elicitation handles this directly. It lets an MCP (Model Context Protocol) server ask the person using Claude for input during a tool call, with either a form or a link. For Ravi, the booking tool could present a form asking which room to take while the call is still in progress.

The capability has a version condition: with Claude, it applies to servers on MCP specification version 2026-07-28. Elicitation also has limits, and Ravi should check those, along with where Claude shows these requests, before he replaces his fail-and-retry workaround.